**The Langfuse Plugin for Claude Code**

Langfuse is the open-source LLM engineering platform for tracing, prompt management and evaluation. LLM stands for large language model. The Claude plugin marketplace on claude.com lists a plugin, also named Langfuse, that gives Claude skills for working with this platform directly from Claude Code.

According to its marketplace listing, the plugin's skills cover five kinds of task. The first is setting up tracing and observability in LLM applications. The second is migrating hardcoded prompts, meaning prompts written directly into application code, into Langfuse's managed prompt system. The third is querying traces and datasets via the Langfuse CLI, the platform's command-line interface. The fourth is configuring CI/CD experiment gates, which provide automated regression checks in a continuous integration and delivery pipeline. The fifth is looking up Langfuse documentation, SDK usage and integration guides.

Beyond these task skills, the plugin carries reference material on two evaluation subjects. One is error analysis. The other is LLM judge calibration, where an LLM judge is a language model used to grade outputs.

Two mechanisms connect the plugin to Langfuse itself. For information about the platform, it fetches the latest Langfuse docs automatically. For work on a user's own Langfuse instance, it uses `langfuse-cli` to interact with that instance.